**Getting the source of the GPL and LGPL packages in the sandbox image**

The Alpine-based sandbox image for self-hosted Claude Managed Agents includes GPL and LGPL packages, and their source (Alpine build recipes, patches and upstream archives) is available for every release. To read it, create a container, copy `/src` to the current directory and remove the container, with `<version>` set to the sandbox image's tag:

```sh
docker create --name cma-sandbox-source us-docker.pkg.dev/anthropic-public-registry/sandboxes/cma-sandbox-source:<version> -
docker cp cma-sandbox-source:/src . && docker rm cma-sandbox-source
```

These commands draw on a files-only image called `cma-sandbox-source`.